A ski resort's staff assistant carries lift procedures, rental forms and refund rules in one giant prompt, so a question about goggles pays for the avalanche checklist too. The developer wants `claude-sonnet-5-5` to pull in knowledge only as a task calls for it.

Agent Skills do this through progressive disclosure, which means loading information in stages so that only relevant content occupies the context window at any time. Each Skill is a directory, and its content arrives in three steps. At startup, Claude loads the metadata: the `name` and `description` from the YAML frontmatter. When a request matches that description, Claude reads the `SKILL.md` instructions with bash. Bundled files follow as needed, with reference files entering context when read and scripts contributing only their output.

Splitting the prompt into one Skill per topic gets that behavior. Messages API requests list them in `container.skills` and include the code execution tool.